The Early Reachability Audit in the Claude Security plugin for Claude Code is built on one premise: "A bug's consequence is set less by the bug than by where it sits." It illustrates this with a contrast. A defect is critical in a handler that an unauthenticated attacker can drive with a single unsolicited message. The same defect is minor when it lies in code that only an authenticated peer can reach, deep in an established session.